**Q: Our worker restarted mid-session and ran the same custom tool twice. How should a Claude Managed Agents (beta) client decide which calls to act on once it's back?**

Filter the calls that appear in the session's event history (`GET /v1/sessions/{id}/events`) with two checks. Leave a call alone if it already has a result. Also leave it alone if your own record shows that you started it. Answer all the remaining calls, for example with a `user.custom_tool_result` event for a custom tool call.

The second check depends on your application keeping track of what it has started, so store that record somewhere that survives the restart. Sessions that use async tools have their own reconnection guidance, which you should check if that applies to you.